`anthropic.ContainerParams` is the struct behind the `OfContainers` variant of a request's `Container` field in the Anthropic Go SDK. Its `Skills` field lists the Agent Skills to load, such as `pptx` for presentations. Its `ID` field is set on a later request that targets the same container, and that request keeps the same `Skills` list beside the id. This variant is non-beta, and skills need a code execution tool in the request.

```go
// First request
first := &anthropic.ContainerParams{Skills: skills}

// Later request on the same container
later := &anthropic.ContainerParams{Skills: skills}
if response.Container.ID != "" {
    later.ID = anthropic.String(response.Container.ID)
}
```